Three headers accompany every raw HTTP call made with cURL to set up an Amazon S3 bucket through the Admin API under Enterprise Frontier Safeguards (EFS, beta) customer-owned storage. One carries your `org:admin` access token after the word `Bearer`. Another names the API version, `2026-10-21`. The third names the beta, and its full form is `anthropic-beta: efs-2026-10-01`.

```
authorization: Bearer $ANTHROPIC_AUTH_TOKEN
anthropic-version: 2026-10-21
anthropic-beta: efs-2026-10-01
```

Here the token is read from the `ANTHROPIC_AUTH_TOKEN` environment variable.